An operator adapting the openshell-policy quickstart in Anthropic's claude-quickstarts repository will look in one place for configuration and another for logic. Changing the review mode, the breaker, what a profile admits, or the API address reached from the OpenShell sandboxes means editing `agentpolicy.yaml`. Reading how prepare, grow, promote, shrink and stop work, or how the environment map, audit collector, prover client, gateway client and Claude reviewer are built, means opening `src/agentpolicy/`.